Going back to the old certificate authority (CA) that you supplied to a Claude Enterprise MCP tunnel is possible while that CA is active and has more than 90 days left. On Helm, set `certificates.caSecret` to the old Secret name and run setup. On Docker Compose, repeat the issuing step with the old CA's files. Then repeat the certificate check and proxy restart or reload using the old `ca.crt`, and on Docker Compose copy the certificate to each added host. Finish before anyone revokes the new CA, and don't revoke the old one. Finally, revoke the unused certificate and, on Helm, delete the new Secret.